**`org_analytics_api_capability_updated` (Claude API compliance activity)**

`org_analytics_api_capability_updated`, with the object name `OrgAnalyticsAPICapabilityUpdated`, is a compliance activity listed by the Claude API's `GET /v1/compliance/activities`. It records that the organization's `analytics_api` capability was enabled or disabled. `previous_value` says whether the analytics API capability was enabled immediately before the change, and `current_value` says whether it is enabled immediately after. Both are booleans that are optional and may be null.

```json
{
  "type": "org_analytics_api_capability_updated",
  "previous_value": false,
  "current_value": true
}
```